An engineering manager named Tomás rolled out an AI coding tool to forty developers. He wants a dashboard of his own design that shows, day by day, how the team uses it, so that he can look at productivity trends alongside his other charts.

The tool is Claude Code, and the Claude API offers Get Claude Code Usage Report for this purpose. The endpoint retrieves daily aggregated usage metrics for Claude Code users. According to the Claude API beta reference, it enables organizations to analyze developer productivity and build custom dashboards, which matches both of Tomás's goals.

```
GET /v1/organizations/usage_report/claude_code
```

Because the metrics are aggregated daily, a day is the natural unit for his dashboard's horizontal axis. The neighboring report at `/v1/organizations/usage_report/messages` covers something different, Messages API usage, and it carries a [Legacy] label that the Claude Code report does not have.